**How to add hand-written support for an unreleased Claude API feature in anthropic-sdk-typescript**

These steps follow the CLAUDE.md contributor file of anthropics/anthropic-sdk-typescript, the official TypeScript SDK for the Claude API, where hand-written helpers and streams sit on top of generated code.

1. **Target the feature's branch.** An unreleased API feature has a branch of its own, and hand-written work for it goes there. This rule is shared by the Claude SDKs and the CLI.

2. **Rebase with `--onto`.** These branches get force-pushed, so use:

   ```sh
   git rebase --onto <new-base> <old-base-sha>
   ```

3. **Let the helper add its own beta.** Methods for a beta API add that API's `anthropic-beta` header value by default, joined with the caller's betas. A helper that needs a beta does likewise, so do not make callers add the value.

4. **Cover any new `message_delta` field.** The stream accumulators, which assemble a message from stream events, copy these fields by hand and quietly drop any they miss. If codegen added a field, handle it for stable and for beta first, then update the tripwire test that guards the list.

5. **Pass new content blocks through whole by default.** Deltas cannot be assumed. `redacted_thinking` blocks, server-tool results and MCP tool results arrive complete in `content_block_start`, while compaction arrives as a placeholder plus one delta. New block types keep appearing.

6. **Choose the example's model ID.** Use a current model ID or its generated constant. For a Bedrock example, use an inference-profile model ID, prefixed with `global.` or with a region such as `us.`.